Speakers from three companies were scheduled to share the Founder stage for half an hour at Code w/ Claude 2026 Tokyo, starting at 10:00 Japan Standard Time. NTT Inc was represented by Takashi Ebihara, Mizuho Financial Group, Inc. by Tatsuto Fujii and Mercari by Carlos Donderis. The agenda gave their joint session the title "Building AI-native across industries with NTT, Mizuho and Mercari".